Can a Kubernetes operator simply point the previous server version at today's configuration? An engineer at a weather-alert startup plans to, since those values files are already tuned.

On self-hosted Claude Managed Agents, the old server can't start with a setting from a later release. A rollback therefore goes back to the files the server had before the upgrade. On Kubernetes that takes two steps:

1. Save a copy of the new release's values files. Repeating the upgrade overwrites them.
2. Place the old server values file, along with each old sandbox values file, in the top directory of the old release's archive.

The old files still need edits before use. They can give back access that was taken away later, so changes such as the current `auth.issuers` value have to be repeated in them.